Lena edits a value on her company's configuration server, glances at her running copy of Claude Desktop, and sees no difference. She is about to ask everyone to reinstall.

No reinstall is needed. Her company uses a bootstrap server, an HTTPS endpoint that returns each user's settings, and running apps re-check it in the background. The interval is `configRecheckIntervalMinutes`, 10 minutes by default. A change counts once a background re-check returns changed values and a second check about 30 seconds later returns the same values.

What follows depends on the setting and the app version:

- Some settings apply without a restart, such as the banner or display name.
- Some start to apply at once but still prompt for a restart, such as removing a folder from `allowedWorkspaceFolders` in Claude Desktop 20.12914.0 or later.
- All others, including inference credentials, apply only after a restart.